Decisions get buried once a thread grows long, so it helps to capture them on a routine. Claude Cowork can check channels such as #marketing-ops and #leadership every weekday at 5pm, find threads given a :decided: reaction since the last run, apply the custom /decision-log skill to each, and append the entries to decision-log.md in Decisions. Access to a local folder requires an awake, powered-on computer with the Claude desktop app open. This combination is set up as a scheduled task.